Settings in the Zoom Video SDK for Windows are reached through dedicated accessors on the `IZoomVideoSDK` interface, listed in the Zoom plugin's Windows API reference in anthropics/knowledge-work-plugins. Audio settings come from `getAudioSettingHelper()`, video settings from `getVideoSettingHelper()`, share settings from `getShareSettingHelper()` and the network connection helper from `getNetworkConnectionHelper()`. For audio device testing, the object has the type `IZoomVideoSDKTestAudioDeviceHelper*`, and the method that supplies it is `GetAudioDeviceTestHelper()`, written with an uppercase G. In the snippet, `sdk` is an `IZoomVideoSDK*`.

```cpp
IZoomVideoSDKTestAudioDeviceHelper* testHelper = sdk->GetAudioDeviceTestHelper();
```